Priyanka administers Claude Enterprise for a logistics company. Months ago she set a custom install rule on a route-planning add-on that the company owns, and she now wants to delete that rule instead of overwriting it with another value.

The Claude Plugins API has an endpoint for this, Remove Plugin Installation Setting:

```
DELETE /v1/organizations/plugins/{plugin_id}/installation_settings/{target}
```

It removes an organization-owned Plugin's own installation setting. The scope is either the whole organization or one RBAC Group, and the `target` segment of the path decides which. Priyanka authenticates with an Admin API key that has the `write:plugins` scope. The call works only on Plugins that the organization owns, and a member-owned Plugin returns 404. The Plugins API is limited to Claude Enterprise organizations and excludes Claude Platform (Claude Console) organizations and organizations with HIPAA readiness enabled.